**The 3-second pause before Claude Code's first prompt**

A 3-second gap before the prompt appears is intentional when Claude Code starts in screen reader mode. Claude Code first prints a line confirming that the mode is on, for example `[Screen Reader Mode: on via settings]`, and then holds off drawing the prompt so your screen reader can read that line to the end. To skip the wait, press any key. For a different length, set the `CLAUDE_AX_STARTUP_QUIET_MS` environment variable, available on Claude Code v2.1.217 or later.